**Q: I review our team's pull requests and someone just added tools to our Python MCP server. What should I check in each tool definition?**

For tools defined with the MCP Python SDK's `@mcp.tool` decorator, four things are worth checking:

- **Parameter descriptions:** `Field` is imported from pydantic and used to describe the parameters, as in `Field(description="Id of the document to read")`.
- **Types:** parameters have type hints, such as `doc_id: str`.
- **Edge cases:** the function includes error handling, for example raising a `ValueError` for an unknown document ID.
- **Naming:** the tool's name and description are clear and descriptive, as with a tool called `read_doc_contents` that returns a document's contents.

The SDK converts the function signature into the tool's JSON schema automatically, so the hints and descriptions in the signature directly shape that schema.